**How to turn on Claude Code fast mode on Google Cloud's Agent Platform**

Fast mode is a Claude Code configuration that makes a supported model respond up to 2.5x faster at a higher cost per token. On Google Cloud's Agent Platform it is offered for two models, Opus 5.6 and Fable 5.2.

1. **Check your version.** Fable 5.2 needs Claude Code v2.1.322 or later, and Opus 5.6 needs v2.1.354 or later. In the Code tab of Claude Desktop, Opus 5.6 stays at standard speed on this provider.

2. **Pick a supported location.** The model has to run in the global region or in the US or EU multi-region. Anywhere else, `/fast` shows a message containing `Fast mode needs Vertex region`, and non-interactive sessions run at standard speed.

3. **Export the region before launching Claude Code.** Each model has its own variable. These lines set both to `global`:

```bash
export VERTEX_REGION_CLAUDE_5_6_OPUS=global
export VERTEX_REGION_CLAUDE_FABLE_5_2=global
```

4. **Switch it on interactively.** In the terminal, choose Opus 5.6 or Fable 5.2 in `/model`, then run `/fast`. Repeat `/fast` in every new session. If you run it while on a model that has no fast mode on Agent Platform, Claude Code moves you to one of those two models.

5. **Or switch it on for a non-interactive run.** Give Opus 5.6 or Fable 5.2 as `--model` and put fast mode in `--settings`:

```bash
claude -p "Summarize this project" --model claude-fable-5-2 --settings '{"fastMode": true}'
```